Ingrid operates a LiteLLM proxy for a media company. Staff will soon log in from Claude Desktop with their Microsoft Entra ID accounts, and she wants the proxy to accept only tokens that her tenant issued for that application.

This is the token validation step of Claude Desktop gateway single sign-on. In LiteLLM it requires a LiteLLM Enterprise license, a database, and a master key. Ingrid merges these settings into `config.yaml`:

```yaml
environment_variables:
  JWT_PUBLIC_KEY_URL: https://login.microsoftonline.com/YOUR_TENANT_ID/discovery/v2.0/keys
  JWT_AUDIENCE: YOUR_CLIENT_ID
  JWT_ISSUER: https://login.microsoftonline.com/YOUR_TENANT_ID/v2.0

general_settings:
  enable_jwt_auth: true
  litellm_jwtauth:
    user_id_jwt_field: oid
    enforce_rbac: true
```

She replaces `YOUR_TENANT_ID` with the Directory (tenant) ID and `YOUR_CLIENT_ID` with the Application (client) ID from the Entra registration. She keeps the `JWT_AUDIENCE` line, since without it the gateway accepts tokens issued to any application in the tenant. LiteLLM also rejects users who have no user record, so those must be created too.